# Worked Example: A Test Run That Reports to Another Claude Code Session

A developer runs two Claude Code sessions on one Mac, on v2.1.224 or later, the minimum for cross-session messaging on macOS. Cross-session messaging lets Claude in one session deliver text to another session. Here a background session runs a long test suite, and a foreground session edits code.

**Step 1: The request.** The developer asks the test session to report each failure to the editing session.

**Step 2: The burst.** Many tests fail at once, and Claude sends a rapid series of messages. When that burst reaches what the editing session's inbox accepts, Claude Code refuses further sends in the test session, which is the sender. The refusal names the burst and offers Claude two ways forward: put the remaining content into one message, or wait. The developer types a revised prompt:

```text
Send the editing session one message that lists all remaining failures
```

**Step 3: The queue.** Batching also suits the receiving side. A session holds at most 50 accepted messages in its queue for Claude to read, and one combined report occupies a single place in it.

**Step 4: The slow exchange.** Later the two sessions settle into a rhythm: one reports a fix, the other reruns the tests and replies. The pace is slow enough that throttling doesn't engage. Two same-machine sessions in this state can exchange thousands of messages without the developer typing anything, and each message that is delivered counts toward usage.

**Step 5: Ending it.** The developer can end one of the sessions or stop it from receiving messages, which means setting `crossSessionInbound` to `refuse`. The test session has finished its job and runs in the background, so the developer attaches to it and runs `/stop`.